**Decision guide: update, complete or close a clinic deadline?**

The `/deadlines` skill in the legal-clinic plugin (GitHub repository anthropics/claude-for-legal) tracks case deadlines for law school clinics in a file called `deadlines.yaml`. Once a deadline has been logged, three modes can change it. The right one depends on what happened in the case.

**Does the deadline still apply, with different details?** Use `/deadlines --update [id]`. Common reasons are a due date moved by a court continuance, an owner changed through reassignment to another student, or notes being added. Each update writes a dated note inline, which keeps the history visible in the entry itself.

**Has the work been done?** Use `/deadlines --complete [id]`. This mode sets `status: completed` and puts today's date in `completed_date`. The skill instructs Claude to confirm with the student that the actual work is finished and filed or submitted. Afterward the deadline drops out of active reports, although its entry remains in the yaml file.

**Has the deadline stopped applying?** Use `/deadlines --close [id]`, which closes the item without completing it. A settled case, a withdrawn motion and a client who dropped the matter are the typical situations. Closing requires a `notes:` entry that explains why.

**What if nobody acts?** When the due date passes and the deadline has not been marked complete, it becomes `status: overdue`. It then shows up in every report until it is explicitly resolved, because the skill does not auto-close overdue items.

| Situation | Mode | What is recorded |
|---|---|---|
| Date, owner or notes changed | `--update` | Dated inline note |
| Work done and filed or submitted | `--complete` | `status: completed`, `completed_date` |
| Deadline no longer applies | `--close` | Required `notes:` explanation |